`Claude Code's fullscreen renderer has repeatedly failed to start on this machine` appears at startup once fullscreen rendering, Claude Code's research preview display mode, has had two failed starts, meaning crashes before the session started successfully. From then on Claude Code stays in the classic renderer. Two things end that state: updating Claude Code, or running `/tui fullscreen`. The sessions in between print nothing about it. Versions before v2.1.236 had no such fallback.